Two reports land on a platform administrator's list. One must show lines of code, commits, and tool acceptance from Claude Code; the other must show the tokens the organization used and the resulting costs. For an organization on the Claude Platform, the code-and-tools report is built on the Claude Code Analytics API, authenticated with a Console Admin API key (`sk-ant-admin01-...`) created by an organization admin. The tokens-and-costs report draws on a different interface, the Usage and Cost Analytics API.